**Once users log in to our Claude Desktop bootstrap server through Okta, they're logged in for model calls too, right?**

That isn't how the separate identity provider (PKCE) mode works. In that mode, the sign-in through Okta, Microsoft Entra ID or another OIDC provider authenticates the request to your bootstrap server, the HTTPS endpoint that returns the user's configuration. Authentication for inference stands apart from it, and its form depends on what your bootstrap response provisions.

Follow the authentication setup of whichever provider your response points Claude Desktop at: gateway SSO, Google Cloud's Agent Platform, Amazon Bedrock, Microsoft Foundry, Claude Platform on AWS, or Claude Models on Google Cloud (Anthropic managed).